**Collecting batch IDs into a slice**

*I want a small Go CLI command that gathers the IDs of our Claude message batches so another step can check on them. How do I walk through them?*

`ListAutoPaging` on `client.Messages.Batches` gives you an iterator. Call `iter.Next()` to advance, and `iter.Current()` to get the batch at that position, including its `ID`:

```go
iter := client.Messages.Batches.ListAutoPaging(ctx, anthropic.MessageBatchListParams{Limit: anthropic.Int(20)})
var ids []string
for iter.Next() {
    ids = append(ids, iter.Current().ID)
}
if err := iter.Err(); err != nil {
    log.Fatal(err)
}
```

The params struct is `anthropic.MessageBatchListParams`, here with `Limit` set to 20 through `anthropic.Int`. Leave the `iter.Err()` check in place after the loop, since that is where a failed listing gets reported.